**Question:** The engineer wants our compromised Claude Enterprise MCP tunnel's tokens killed, but I've archived it and don't know how to get back to its page. Also, aren't the tokens dead anyway?

**Answer:** They aren't: archiving leaves the tokens unrevoked, and revoking them is the Owner's job.

1. On the **Tunnels** page, set **Status** to **All**.
2. Open the archived tunnel.
3. Revoke each token listed under **Setup tokens** and each one under **Connect tokens**.
4. If any revoke fails, tell the engineer who runs the stack.

Skip this step only when the tunnel's banner said "This is a beta tunnel."